Suppose a request to a Claude 5.5 or earlier model uses structured outputs or strict tool use, and you want a newer model as backup under server-side fallback, a Claude API beta. Default routing won't pick anything later than Claude 5.5, which can leave the refusal as the result. Naming the newer model has two consequences: its own rules govern the attempt, rarely ending in `schema_enforcement_failed`, and a strict server tool other than code execution triggers a 400 error. The place to name it is the `fallbacks` list.